Nobody on the team behind a security-operations chat assistant can say for certain whether their code ever alters past turns. It rebuilds the `messages` array from several tables on each request, and a move to Claude Mythos 5.2 is next.

A test answers the question. Edits to earlier turns invalidate the thinking blocks (the model's reasoning) that follow them, so code that builds `messages` itself should be checked against `claude-mythos-5-2`. Run a session with the `thinking-binding-controls-2026-08-01` beta header and `prefix_mismatch_behavior: "drop_block"`, and log `input_transformations`. Every `prefix_binding_mismatch` entry in that log needs a fix.

From then on, the team keeps the conversation history append-only: new turns go at the end, and earlier content stays as it was sent. That practice has a second benefit, because an append-only history also keeps the prompt cache warm.